**What actually is a plugin marketplace in Claude Code? Is it some hosted service I have to sign up for?**

It's something you build and host yourself. A Claude Code plugin marketplace is a directory or repository that holds a file at `.claude-plugin/marketplace.json`. That file is the catalog: it names each plugin you offer and says where Claude Code should fetch it from.

To distribute it, you push the directory to a git host. Anyone who has access to that repository can then register the marketplace in their own Claude Code with a single command, and from that point on they install your plugins out of it.